Markdown is a text syntax that uses asterisks for bold and hyphens for list items, and it can appear in Claude's reply when the prompt never says the reply is a text message. In a Claude Academy example for Claude Platform, a one-line reminder prompt produced lines like these:

```
**Time:** 2:30 PM
- Please arrive about 10 minutes early.
```

A phone displays those asterisks and hyphens as plain characters. Saying in the prompt that the reply is a text, and whether Markdown is allowed, addresses the cause.